**Checklist for a 401 on the first Java request to Claude**

Status 401 is what the Claude API returns when a client calls it without a credential. To fix that case in the Anthropic Java SDK, look at what you have available. After a CLI sign-in, or with Workload Identity Federation in place, the SDK can locate a credential itself through `fromEnv()`:

```java
AnthropicClient client = AnthropicOkHttpClient.fromEnv();
```

No key or token option has to be set in that situation. If you would rather pass a value yourself, an access token (one issued by federation, for instance) goes to the `authToken()` builder method, and a Developer API key goes to `apiKey()`.